After changing the install rule on her company's plugin catalog, Noor wants her script to log what was saved rather than just print "done".

The Update Plugin Marketplace endpoint of the Claude Enterprise Plugins API (`POST /v1/organizations/plugin_marketplaces/{marketplace_id}`) gives her that: it returns a `BetaPluginMarketplace` object describing the marketplace. An example 200 response reads:

```json
{
  "id": "marketplace_01HxQ3v9KpZ2mTn8RwLc4Ys7",
  "created_at": "2026-03-14T09:26:53.589793Z",
  "default_installation_preference": "auto_install",
  "last_sync_ended_at": "2026-03-14T09:26:53.589793Z",
  "last_sync_read_sha": "9fceb02d0ae598e95dc970b74767f19372d61af8",
  "name": "engineering-tools",
  "owner": {
    "type": "organization"
  },
  "source": "directory",
  "sync_status": "success",
  "type": "plugin_marketplace"
}
```

Noor can log `id`, `name` and `default_installation_preference` together, so each line records which marketplace was updated and which default the response reports. The same body also carries `last_sync_ended_at`, `last_sync_read_sha` and `sync_status`, which she can keep alongside it. Her call is authenticated with an Admin API key that has the `write:plugins` scope.